The `Source` property of a `DocumentBlockParam` holds the document that a user message carries to the Claude API in Anthropic's C# SDK. Its type is the union `DocumentBlockParamSource`, so the assigned value is one of five variants: `Base64PdfSource`, `UrlPdfSource`, `PlainTextSource`, `ContentBlockSource` or `FileDocumentSource`. The block below uses the base64 PDF variant, with `base64String` holding the encoded file.

```csharp
new DocumentBlockParam { Source = new Base64PdfSource { Data = base64String } }
```